**"Telemetry endpoint" setting: address check in Claude for Government**

The "Telemetry endpoint" setting sits under Config > Compliance and telemetry in Claude for Government. Release 2026.09.02.1 made a breaking change to it: the setting began refusing any address that products can't use, such as one that contains a password or a `?` query. The check was not applied retroactively. An address that an admin had already saved is checked only when the setting is next changed.